**Knowing the person versus knowing the record in MCP**

A print shop's customer can have several unfinished orders, so identifying the customer isn't enough for the shop's MCP (Model Context Protocol) server to put a photo in the right order. Two separate questions are involved: who is using Claude, and which record that person means. The first is answered by OAuth sign-in, which stops at the person's identity. The second is answered by an ID that the server assigns to each order when it is created and that Claude sends back with later calls, known in MCP as a handle.